# Reading an srt-proxy Refusal: A Decision Guide for Clients

`srt-proxy` is the HTTP proxy of Anthropic's Sandbox Runtime run without a sandboxed child, and an external process called the decider rules on each request. In proxy-only mode, every refusal the proxy answers itself carries an `X-Deny-Reason` header. The code shows where to look.

**Look at the destination** for these 403 codes:
- `host_not_allowed`: the CONNECT or request named a host outside the decider's lists, or the parent proxy answered it with `403 unlisted`.
- `address_not_allowed`: the target resolves only to addresses the proxy may not dial.

**Look at the decider** for these:
- `decider`: it denied the request, and the status is the one it chose.
- `decider_unavailable` (503): no verdict came in time, or the decider is gone.

**Look at the request itself** for these:
- `bad_request` (400): the decider cannot be asked about the request, the request target is malformed, an HTTP/1.1 request lacks Host, or the head is past 2 MiB.
- `misdirected` (421): the Host header, the TLS server name or an absolute-form authority does not name the target, or the server name could not be read.
- `method_refused` (405): the method was `TRACE` or `TRACK`, on plain HTTP or inside a terminated tunnel. The decider is not asked.

**Look at concurrency** for `too_many_tunnels` (503), which means more TLS-terminated tunnels than the limit are open.

Whatever the code, a client should not reuse the connection after a response with `X-Deny-Reason`. Following a refusal it generates itself, the proxy closes the client connection once the response is written, although that response still says `Connection: keep-alive`. The connection may stay open after some refusals, such as `tunnel_required` and a parent proxy's own refusals.